**"Check which account you're signed in to" and the Claude Code email mismatch error**

"Check which account you're signed in to" appears in Claude when the single sign-on (SSO) callback shows an email different from the one the person entered at login. It is one symptom of an Okta SSO/SCIM email mismatch, where Okta's SCIM provisioning and SSO draw email from different profile fields. Another symptom shows up in the Claude Code CLI, which displays an email mismatch error during the authentication flow. The mismatch applies to Enterprise plans and Console organizations using SCIM provisioning.